**Network needs of an SSH remote session host**

The host of an SSH remote session in Claude Desktop on third-party (3P), 1.40609.0 or later, sends model requests itself, so it needs its own network route to the inference endpoint and has to trust the endpoint's certificate. Claude Desktop gives the remote Claude Code engine the endpoint address. It doesn't pass along the device's proxy settings, its CA certificates, or the `AWS_*` and `GOOGLE_*` variables in the user's shell. A gateway at `localhost` on the device is refused for remote sessions.